Fully marked-up Word documents with high-90% accuracy are the reported end product of a contract workflow that starts from an email bundle with hundreds of pages of contracting data. Along the way, agreements are deconstructed, each is analyzed against a 300-point playbook of review points, and linked documents are scraped. Anthropic's customer case study attributes this workflow and its accuracy figure to Wordsmith, a Claude-powered platform for in-house legal teams.